**A known failure first, then the real numbers**

How can a team tell a harness that never edits history from a test setup in which the check never ran? Both report zero breaks. On models with preserved thinking, such as Claude Mythos 5.2, the Claude API rejects or drops a replayed thinking block when content sent before it has changed. The way to separate the two cases is to send a conversation with a deliberate edit and confirm the API flags it. The self-test built into the Python migration probe `drop_block_probe.py` performs that control run, and prefix-break measurements deserve trust only after it passes.